**AWS calls succeed, the Claude API exchange doesn't**

A drone-survey company's EKS pod calls AWS services without trouble. Its developer handed the file at `AWS_WEB_IDENTITY_TOKEN_FILE` to Anthropic as well and got `401` `Authentication failed`.

This is the most common EKS-side failure in Workload Identity Federation (WIF): the token's `aud` claim doesn't match the federation rule. IAM roles for service accounts (IRSA) injects that file with `aud: sts.amazonaws.com`, for AWS role assumption. The rule expects `https://api.anthropic.com`.

Fix it by projecting a second token with the right audience:

```yaml
volumes:
  - name: anthropic-token
    projected:
      sources:
        - serviceAccountToken:
            audience: https://api.anthropic.com
            expirationSeconds: 600
            path: token
```

Mount the volume at `/var/run/secrets/anthropic.com` and set `ANTHROPIC_IDENTITY_TOKEN_FILE` to `/var/run/secrets/anthropic.com/token`. To confirm the diagnosis, check the deny reason on the authentication history page in the Claude Console (`platform.claude.com/keys/workload-identity?tab=history`).